**Overnight Claude job with tool calls: can it still be batched?**

*Nobody reads the results until morning. I assumed the tool loop ruled batching out.*

It doesn't have to. When no one is waiting on the response, the Batch API is the cost lever to use. If you have to, flatten the tool loop into a single request: pre-fetch the inputs the tools would have returned and supply them up front. Two cases call for skipping it. One is a user waiting on the answer, since batching adds latency; your overnight job is clear there. The other is flattening that changes how the model reasons, so run the flattened version through your eval and compare pass rate and cost per task before you switch.